Players of an online mystery game question a detective character in real time, and the studio behind it wants to pay for speed where the audience is waiting. The character is an agent on Claude Managed Agents, which is in beta. An agent is a saved configuration of model, system prompt and tools.

Fast mode is the option to look at, and turning it on takes two steps. First, the studio picks a model that supports fast mode on Claude Managed Agents. Second, it passes `model` as an object and sets `speed` there:

```json
{"id": "claude-opus-5-5", "speed": "fast"}
```

With the Python SDK, creating the agent looks like this:

```python
agent = client.beta.agents.create(
    name="Detective",
    model={"id": "claude-opus-5-5", "speed": "fast"},
    system="You play a detective in a mystery game.",
)
```

Fast mode carries premium pricing, so the studio should budget for it before switching the character over.